The Files API, the Claude Platform feature for uploading files and referencing them by `file_id`, is not HIPAA eligible. Its data handling status under HIPAA is Not eligible. The Files API has the same status for zero data retention, so it qualifies under neither of these two data handling categories, even though it is a stable feature available on every model.